A customer success manager is preparing for a renewal call with a small client whose record is nearly empty. She wants to know whether anything happened there recently that might come up in the conversation.

The account-research skill of the Common Room plugin, in Anthropic's knowledge-work-plugins repository, sets a rule for going to the web. Claude is told to skip web search when Common Room returns rich data. It searches in two cases: when the data is sparse, meaning few properties, no activity and no scores, or when the user asks for news or external context. Her case meets both.

The search takes this form, limited to the last 30 days:

```
"[company name]" news
```

The skill directs Claude to look for funding, acquisitions, launches and executive changes in the results.